Who builds the request decides whether history editing is a concern on Claude Fable 5.2. If Claude Code, claude.ai, Claude Managed Agents or the Claude Agent SDK does it, nothing changes. If an application assembles `messages` itself, it might change, reorder or remove an earlier message, and Claude Fable 5.2 rejects the request with a 400 error when anything before a thinking block differs from when the model produced it. To learn whether the code does this, run the test in the prefix check section of the migration guide for Claude Fable 5.2 and Claude Mythos 5.2.